**I assumed the model still runs between every tool call, even when Claude calls tools from a script. If so, why batch anything?**

That assumption is off. In programmatic tool calling on the Claude API, where Claude's code calls your tools inside the code execution container, the model is not re-sampled between tool calls within one code execution. Skipping those samples is where the latency benefit comes from.

Batching follows directly from it. Twenty record lookups in a single code execution run back to back with no model turn between them, so group similar operations into one execution when possible. Strictly sequential workflows, where Claude must reason over each result before the next call, can't skip the model round trip and are a weak fit.